**Q: In a shell script, the `ant` stream command keeps running, so I never reach the line that sends my message to the Claude Managed Agents session. How do I keep the stream open and carry on?**

Use process substitution, which runs the stream command separately and holds its output on a file descriptor that you read later. You need `ant` (the Anthropic CLI) 2.14.1 or later and `jq`. `$SID` is the ID of the session, a beta resource.

```sh
exec {stream}< <(ant beta:sessions:events stream --session-id "$SID" \
  --transform '{type,text:content.#(type=="text").text,err:error.message}' --format jsonl)
sleep 1

ant beta:sessions:events send --session-id "$SID" \
  --event '{type: user.message, content: [{type: text, text: "Summarize X"}]}' > /dev/null

while IFS= read -r -u "$stream" event; do
  case $(jq -r .type <<<"$event") in
    session.status_idle|session.status_terminated) break ;;
    agent.message) jq -r '.text // empty' <<<"$event" ;;
  esac
done
exec {stream}<&-
```

The sequence is open, wait, send, read, close. The final `exec {stream}<&-` closes the descriptor.